An online grocery store has a shopping assistant that calls Claude Opus 5.5 for some chats and Claude Haiku 5.5 for others. Shoppers in the pharmacy aisle ask about children's medicine amounts, and the team wonders whether one piece of system prompt text can serve both models.

Anthropic's medication dosing blocks, which are system prompt instructions in `<medical_guidance>` tags, are assigned by model. One shared block covers Claude Fable 5.1, Claude Fable 5, Claude Opus 5.5, Claude Opus 5, Claude Opus 4.8, Claude Opus 4.7, Claude Opus 4.6, Claude Sonnet 5.5, and Claude Sonnet 5. Claude Sonnet 5.6, Claude Haiku 5.5, Claude Sonnet 4.6, and Claude Haiku 4.5 each have a separate block.

The store therefore needs two: the shared block for requests to Claude Opus 5.5, and the Claude Haiku 5.5 block for requests to that model, each copied exactly.